`claude-chat-history`, the on-device IndexedDB database of Claude for M365 conversations, keeps some files in full. Images, PDFs, `.pptx` files, and `.potx` files that a user attaches are stored. Every attached file is stored when the chat is in Outlook, in a third-party platform deployment, or running while code execution is off. The database also holds other files Claude downloads to work with, the files of skills a conversation used, files returned by connectors, and data Claude saves while working. These can include document content and, in Outlook, email and calendar data from Microsoft Graph.